**Why might output tokens go up on Claude Sonnet 5.5 after opting into dropped thinking? I thought dropping would make requests cheaper.**

The blocks that the preserved-thinking check drops aren't billed, so that part of your expectation holds. The cost appears on the output side. With `drop_block`, the Claude API removes `thinking` blocks that no longer match the conversation (because an earlier turn, the system prompt or the tool list changed) instead of returning a 400 error. Claude Sonnet 5.5 can no longer read that reasoning, so it re-creates it, and this can increase output tokens. When you weigh dropping, count both effects: no charge for the dropped blocks, and possibly more output tokens for reasoning that has to be produced again.